Per-user spend limits in Claude Enterprise stay in place after the migration from Standard and Premium seats to usage-based seats, but they measure more. On Standard and Premium seats, such a limit counts only usage credits, called "extra usage" in settings. On usage-based seats, it counts all of the user's usage. A user with a $0 limit is blocked right after migration, and one with a very low limit, such as $1, can be blocked soon after.